Personal Finance (beta, US only, Pro, Max, and Ultra plans) changes how Claude treats a chat once linked accounts have been used in it. Claude is designed not to save anything from that chat to memory or to search that chat later, and it leaves the chat, title included, out of the monthly recap. Within the chat Claude can still show text and tables and make plain text files such as .csv files. It may not be able to run code or work with Word, Excel, PowerPoint, or PDF files.